**Q: A teammate says choosing a specific AWS region for Claude on Bedrock is free and only the fancy multi-region routing costs extra. True?**

Your teammate has it backwards. Claude in Amazon Bedrock, which runs on the `bedrock-mantle` endpoint, offers two endpoint types, and the single-region one is the one that costs more.

- **Global** routes each request dynamically across all available regions to get maximum availability. It has no pricing premium.
- **Regional** resolves to the one AWS region that you name and is intended for data-residency requirements. Its price is 10 percent above the Global price.

So pinning traffic to one region adds 10 percent to the rate, while letting Bedrock route across regions through the Global type adds nothing.